Claiming work needs broad reach, while serving one session needs little, and the openshell-policy reference in `anthropics/claude-quickstarts` uses a different credential for each. Any session queued to the worker environment can be claimed with a key that only the poller and the opening lines of `on-work.sh` hold and that no sandbox receives: the environment key. A sandbox's worker instead gets, over stdin, short-lived access to its session's routes. That credential stays out of files, arguments, environment variables and the stored sandbox definition, and the hook's `admit` holds it briefly to read the session's agent. It is the session token, also called the worker token.